Simple questions have become slow and expensive in a museum's collection research tool. A curator asks for the acquisition year of one painting, and the agent starts several helpers before answering. The tool's harness, meaning the code that runs the model and its tools, lets the model launch subagents, which are secondary agents that take over part of a job.

Claude Opus 5 delegates to subagents more readily than prior models. Delegation pays off on sizeable tracks of work that are genuinely independent, such as separate surveys of unrelated collections. Applied to small tasks, it multiplies cost and time. A developer whose harness supports subagents has two options with Claude Opus 5: write explicit guidance in the prompt about which scenarios warrant delegation, or set deterministic caps on how many agents can be launched.